A pension fund's investment officer oversees several portfolios and spends every Friday afternoon assembling a picture of what each one holds and whether it is ahead of or behind its benchmark. She would prefer to spend that time interpreting the results.

Claude for Financial Services lists portfolio management among its common use cases. It monitors positions across portfolios and tracks performance against benchmarks, which are the two tasks filling her Fridays. The solution includes Claude Enterprise with specialized capabilities for financial analysis, and a dedicated implementation team helps connect the data sources most relevant to her workflow. Connecting a data provider requires a valid license for that provider. She should treat what she gets as input for her own judgment, since Claude for Financial Services is built for research and analysis, not investment advice.